**Will install** is a field that can appear in the Claude Code plugin details pane, alongside the plugin's description. It lists the commands, agents, skills, hooks, and MCP and LSP servers that the plugin adds. For a plugin from a local or custom marketplace, the pane can show `Components will be discovered at installation` instead. Read the pane before installing, since a plugin can run hooks and MCP servers.